The tres-report-advisor skill, part of the TRES Finance plugin for Claude Code, lists four transaction-level reports, each with an API type for programmatic generation. Transaction Ledger (`BASIC_RAW_TRANSACTIONS`) is the basic list with sender, receiver, amount and chain. Realized Gains & Losses (`EXTENDED_RAW_TRANSACTIONS`) has transactions plus cost basis and realized gains. Cost Breakdown (`COST_BREAKDOWN_RAW_TRANSACTIONS`) has transactions with a per-lot COGS (cost of goods sold) breakdown. Rollup Breakdown (`ROLLUP_BREAKDOWN`) shows the individual transactions behind a rollup entry, meaning an aggregated one.